Anthropic's commercial terms set two defaults for an organization's Claude Team or Enterprise account: conversations and files are not used to train AI models, and they aren't visible to colleagues unless the user shares them. Two qualifications matter. The account's Primary Owner, a role held by one person per organization, can export all conversations. Anthropic may also process them for internal processes such as safety-related review, product support or incident response, which Anthropic's Data Processing Addendum describes.